Berth availability at a marina comes back as an HTML table with the harbour's full history attached, and the scripts Claude writes to compare berths keep misreading it.

With programmatic tool calling, Claude's code in a code execution container deserializes tool results, so the tool should be designed for code. Return JSON or another machine-readable format, include only the necessary data to keep processing overhead low, and document the JSON structure and field types in the tool's description:

```json
"description": "Lists free berths. Returns a JSON array of objects with berth_id (string), max_length_m (number) and has_power (boolean).",
"allowed_callers": ["code_execution_20260120"]
```

A matching result is the string `[{"berth_id": "B7", "max_length_m": 12.5, "has_power": true}]`, with the history left out. On the Claude API this needs the code execution tool at `code_execution_20260120` or later and a supporting model such as `claude-sonnet-5-6`.